KoalaFix does not fetch memory exports from other services. A user of this shared team memory connector, listed in the Claude marketplace, can paste an export from another assistant, and KoalaFix then saves it as a private note. The user finds that note by searching private memory and hides it by retiring it. Erasing the original deletes the note along with any team copies.